**Troubleshooting: a Claude image description from LlamaIndex stops mid-sentence**

**Applies to:** Python code modeled on the March 2024 Claude Cookbook notebook "Multi-modal", which uses `AnthropicMultiModal`, the LlamaIndex class that sends text and images to Claude.

**Symptom:** the printed description breaks off before its last sentence is finished.

**Code that showed it:**

```python
import os
os.environ["ANTHROPIC_API_KEY"] = "YOUR Claude API KEY"

from llama_index.core import SimpleDirectoryReader
from llama_index.multi_modal_llms.anthropic import AnthropicMultiModal

image_documents = SimpleDirectoryReader(input_files=["prometheus_paper_card.png"]).load_data()

anthropic_mm_llm = AnthropicMultiModal(max_tokens=300)
response = anthropic_mm_llm.complete(
    prompt="Describe the images as an alternative text",
    image_documents=image_documents,
)
print(response)
```

**What the recorded run printed:** the output for the Prometheus paper card gave the diagram's title and walked through five numbered parts: Contributions, Feedback Collection, Results, Insights and Technical Bits. It then began a new paragraph and ended on the words "The diagram uses". The code names no Claude model, so this is a record of one run and not a statement about a particular model version.

**Where to look:** the notebook does not explain the cutoff. The constructor call `AnthropicMultiModal(max_tokens=300)` holds the only setting the code supplies, which makes the 300 the first value to reconsider when you need a longer description. In this code it is set when the object is created, while `complete` receives just the `prompt` text and the `image_documents`.

**When adapting the code:** keep the order shown. The Claude API key reaches the class through the `ANTHROPIC_API_KEY` environment variable, which is assigned with `os.environ` ahead of the constructor call, and the placeholder string has to be swapped for a real key.